**Reviewers keep asking why the grader gave a 4. I was about to stuff the rationale and the token counts into `scores` in my hillclimb state. Bad idea?**

Yes, because `scores` holds only numbers keyed by metric id. Hillclimb's `state.json` (schema v2) gives both things their own optional fields on the `RepResult`, the record for a single run. The judge's reasoning goes in `explanation`, a map from metric id to the rationale string. Runtime measurements go in `perf`, a map from perf field id to a number; `in_tokens`, `out_tokens` and `latency_s` are among the ids the `report.html` renderer surfaces by default.

```json
{
  "scores": { "clarity": 4 },
  "explanation": { "clarity": "The steps are correct but out of order." },
  "perf": { "in_tokens": 812, "out_tokens": 240, "latency_s": 3.1 }
}
```